A coding agent for firmware teams starts each job on Claude Opus 5.5. Midway through one job a request was refused, Claude Opus 5 took over as the fallback model, and several turns of reasoning piled up there. The maintainer is considering moving the job back to Claude Opus 5.5 and fears that one model's reasoning will be lost.

On Claude Platform the two directions differ. Going forward, no permitted fallback model can read the thinking of the model that declined; the API drops unreadable blocks, returns no error, and doesn't bill them. Going back, the originally requested model reads both models' thinking, meaning its own and the fallback model's.

The exception covers certain model pairs that work only on particular cloud platforms, which Anthropic's Preserved thinking guide lists, so the maintainer should check his pair and platform there. The standard advice is still to keep later turns on the model that answered.